**Webhook-driven worker calls in TypeScript**

*I've seen the Python way to wake a Claude Managed Agents self-hosted worker by webhook. We're a TypeScript shop, so what are the equivalent calls?*

The shape carries over with camelCase names. Three calls do the job. First, verify and parse the delivery:

```typescript
client.beta.webhooks.unwrap(body, {headers})
```

For a `session.status_run_started` event, create a poller that claims work items without blocking and stops when the queue is empty:

```typescript
client.beta.environments.work.poller({environmentId, environmentKey, blockMs: null, reclaimOlderThanMs: 2000, drain: true, autoStop: false})
```

Then service each claimed `work` item:

```typescript
client.beta.environments.work.worker({workdir}).handleItem({workId, environmentId, sessionId, environmentKey, workSecret: work.secret})
```

`autoStop` is false because `handleItem` force-stops the item itself, and `workSecret` lets the worker mount the session's memory stores. Run the polling and handling in a detached promise so the webhook gets acknowledged straight away.